A moving company's chat alert announced "switch failed, crews still on the old quoting plugin" after a `500` response. Crews were in fact already using the new build.

The alert assumed too much. When the Claude Enterprise Plugins API answers `POST /v1/organizations/plugins/{plugin_id}` with any `5xx`, the served version (the version members receive) might have changed anyway. The request is safe to repeat, so retry with backoff up to a limit that you set yourself. Before giving up, fetch the plugin and let the alert report what is really being served. In Python:

```python
client = anthropic.Anthropic()

plugin = client.organization.plugins.retrieve("plugin_01Hq3vX8kZcN2mB7pR4tY9wL")
print(f"served_version_id: {plugin.served_version_id}")
```

This read needs the `read:plugins` scope, in addition to the `write:plugins` scope that the switch uses. For a `503` that persists, choose another version or contact support.